**The `agent.multiagent` field as a pause checklist**

A session's `agent.multiagent` field (`Agent.Multiagent` in C# and Go) is where you look for an agent that a coordinator uses as a subagent. On a self-hosted Claude Managed Agents server, pausing the subagent doesn't pause those coordinator sessions. Their sandboxes can keep their access, and the subagent's calls can still start or finish after its status reads `paused`. Pause every coordinator whose sessions have the agent in this field. The paused agent's own session list won't help with the search, because it omits coordinators' sessions.